`products[]` narrows reads on both the `/usage` and `/cost` endpoints of Claude Platform's Usage and Cost Analytics API. Its values are `messages_api`, `message_batches_api` and `managed_agents_api`.

```
GET /v1/organizations/analytics/cost
  products[]=messages_api
  products[]=message_batches_api
```

Only rows attributed to the named products survive. Rows with no product are dropped, and so is traffic attributed to some other product, so the filtered total needs a comparison with an unfiltered read.